**Q: Is CLRSupport the setting that turns my wrapper project into C++/CLI? I'm setting one up around the Zoom SDK.**

Yes. In the Zoom plugin's SDK wrappers guide, from Anthropic's knowledge-work-plugins repository, setting `CLRSupport` to `true` in the wrapper's `.vcxproj` is what enables C++/CLI. The guide pairs it with two other properties: `ConfigurationType` is `DynamicLibrary` and `CharacterSet` is `Unicode`.

```xml
<PropertyGroup>
  <ConfigurationType>DynamicLibrary</ConfigurationType>
  <CLRSupport>true</CLRSupport>  <!-- Enable C++/CLI -->
  <CharacterSet>Unicode</CharacterSet>
</PropertyGroup>
```

In the guide's `videosdk-windows-dotnet-quickstart` layout, the project file carrying `CLRSupport=true` is `ZoomVideoSDK.Wrapper.vcxproj`, inside the `ZoomVideoSDK.Wrapper` folder, which holds the wrapper that lets C# apps use the native Zoom SDK.